Two colleagues at a crypto brokerage want TRES Finance's blockchain accounting workflows in Claude Code. One is an accountant who simply wants to use them, and the other is a developer with a copy of the plugin's folder on her laptop. The TRES Finance plugin's README gives a route for each.

The accountant installs through the Claude Code plugin system:

```bash
/plugin marketplace add tres-finance/tres-finance-plugin
```

The developer, who is doing local development, points Claude Code at the directory instead:

```bash
claude --plugin-dir ./tres-finance-plugin
```

The first command names the `tres-finance/tres-finance-plugin` marketplace, while the second takes a local path with the `--plugin-dir` flag. When the developer asks about licensing, the answer is that the plugin is under the MIT license.